**Who's supposed to do the linking when end customers hit Claude via our app on Microsoft Foundry: me as Azure admin, or someone at Anthropic?**

Your Anthropic account team. Ordinarily you'd link an Azure subscription yourself, proving that you administer it so that your organization's Anthropic programs can apply there. That changes when your own customers use Claude through your product on Claude in Microsoft Foundry. In that case, don't link the Azure subscription, even though you have the admin rights to do it. The account team links your Foundry organization instead. To see what to send them, read "If you use Microsoft Foundry" in "Use user profiles on a cloud platform".